**Q:** We're about to push Claude Code to every agency laptop on Claude for Government. Should I just test it while logged in as admin on my own machine first?

**A:** Test on one device first, but split the work between two accounts. Use an administrator account to place the managed settings (the system-level configuration that sends users to your agency's gateway sign-in) at the location for that operating system, such as `/etc/claude-code/managed-settings.json` on Linux or `/Library/Application Support/ClaudeCode/managed-settings.json` on macOS. Then run the confirmation checks as an ordinary user: the sign-in screen, `claude doctor`, `/status`, and a test change to an organization setting. Finish all of this before the wider rollout of the command-line tool. Claude Code is in early access in Claude for Government.